**From first alert to switching it off**

A freelance developer is wiring a client's on-call agent to a PagerDuty-style MCP server for a three-month contract. She needs the whole sequence: how alerts start, how they keep coming, and how to stop them when the contract ends.

Webhook delivery in the MCP Events extension (SEP-3415, created 2026-10-05, status Final) runs as follows.

1. The client calls `events/subscribe` with `{name, arguments, delivery: {url, secret}, cursor, ttlMs}`.
2. As events occur, the server POSTs `{eventId, name, timestamp, data, cursor}` with a Standard Webhooks signature, and the endpoint answers 200 OK.
3. Before each `refreshBefore` (the expiry the server granted), the client calls `events/subscribe` again with the same key.
4. To finish, the client sends `events/unsubscribe` with `{name, arguments, delivery: {url}}`, or stops refreshing and lets the TTL expire.

A subscription granted no expiry never lapses, so ending that one takes `events/unsubscribe`.